Model gateway buffering has a possible price beyond the failed turn on a self-hosted Claude Managed Agents server whose replies stream. A buffering gateway holds a reply back, and once the hold outlasts `limits.stream_idle_timeout` (5 minutes by default), the server retries. It goes on retrying until the turn fails. Each of those attempts might be billed, so a single long reply can produce several charges and still end in failure. Turn buffering off in the gateway, or turn off streaming if that isn't possible.